**When Claude calls start failing because of our encryption key, how can on-call tell whether a person turned it off or our KMS is down?**

Look at the status and the error code from the Messages API. For customer-managed encryption keys (CMEK), the two cases differ:

| Status | Code | Cause |
| --- | --- | --- |
| 400 | `cmek_key_disabled` | The workspace's key is disabled |
| 503 | `cmek_key_unreachable` | Anthropic can't reach the key, for example during an outage of your key management service (KMS) |

The 503 is one that you can retry. For the 400, someone has to re-enable the key, and requests that failed while it was disabled aren't retried afterward.